An architecture firm's in-house developer, Tomasz, has a Windows review tool where remote colleagues present floor plans. When someone starts presenting their screen, he wants it to appear in a dedicated panel of the app.

The Zoom Video SDK for Windows hands him the right object in the `onUserShareStatusChanged` callback: an `IZoomVideoSDKShareAction`, which controls the subscription to a remote share. According to the Zoom plugin's Windows API reference (a partner-built plugin in anthropics/knowledge-work-plugins), `subscribeWithView(hwnd, aspect)` renders the share to a window identified by its HWND, and `unSubscribeWithView(hwnd)` stops rendering. Plain `subscribe()` and `unSubscribe()` start and end the subscription. All four return `ZoomVideoSDKErrors`.

Three getters complete the interface. `getShareCanvas()` returns an `IZoomVideoSDKCanvas*`, `getSharePipe()` returns an `IZoomVideoSDKRawDataPipe*` for raw share data, and `getShareType()` returns a `ZoomVideoSDKShareType`, such as screen or window, which Tomasz can use to label the panel.